Pottery students photograph their glaze test tiles, and the studio's app asks Claude to describe the colors. The developer uploaded the pictures and then reused the attachment code written for the kiln manual PDF.

Pictures have their own block type. A file uploaded to the Claude Files API as JPEG, PNG, GIF or WebP (`image/jpeg`, `image/png`, `image/gif`, `image/webp`) belongs in an `image` content block, meant for image analysis and visual tasks. The `document` block is for PDFs and plain text. In the Messages request, each tile photo is referenced like this:

```json
{
  "type": "image",
  "source": {
    "type": "file",
    "file_id": "file_011CPMxVD3fHLUhvTqtsQA5w"
  }
}
```

The `source` object holds `"type": "file"` and the `file_id` from the upload. Images are supported on all current Claude models.